**Q: A colleague told me Semgrep's Autotriage always cuts a security backlog by 60%. Is that the claim?**

Not quite. Semgrep's listing in Anthropic's "Powered by Claude" directory says Autotriage reduces backlogs by up to 60%, so the number is an upper figure and it is Semgrep's own claim. According to the listing, Autotriage does this by eliminating false positives, and it also suggests which findings can be deferred or ignored. Autotriage belongs to Semgrep Assistant, which provides recommendations to review, triage and remediate security findings and gives developers code suggestions for fixes in their workflow. The directory files Semgrep under both Coding tools and Cybersecurity.